**The merge rule for flags and stdin**

The merge rule of the `ant` CLI for the Claude API covers commands that get both flags and a JSON or YAML document on stdin: the two are combined, and flags take precedence. The document is sent in full, including nested fields for which no flag exists.

```bash
ant beta:agents create --name "Researcher" <<'YAML'
name: Research Agent
model: claude-opus-5-6
YAML
```

This creates an agent (a beta resource) named `Researcher`, taking `model` from the document and the name from the flag.